Hannah trains new staff at a catering company and is drafting a tip sheet for Claude for M365, which everyone there uses with a Claude account sign-in. Her draft says that names of files can never appear when the add-in reports an error. That sentence needs a qualifier.

Before Claude for M365 sends an error report to Sentry under a Claude account sign-in, the add-in removes the error text, the input of a tool that failed, and the names of files, skills, and connectors. It removes them from the fields known to carry them.

The filter works by matching field names. If such text sits in a field that the filter does not name, it is not removed. An accurate line for Hannah's sheet says that the add-in strips this text from known fields, and stops short of promising that none of it can reach Sentry.